**A session budget doesn't cut off open work**

A session budget is the cost limit that you can set when you create a Claude Managed Agents (beta) session, and it can't be added later. If the session also has async tools, where the agent runs tool calls from scripts while it keeps working, the budget isn't a hard ceiling. Work that is already open when the session reaches the cap can continue. As a result, the session's list cost can finish above the budgeted amount.